End User and Gatekeeper are two of the five personas in the Spark persona classification, part of the Contact Signals guide in the partner-built Common Room plugin. The guide defines an End User as a primary product user who influences renewal through NPS (Net Promoter Score) and feedback. It defines a Gatekeeper as someone who controls access and must be navigated carefully. The plugin lives in Anthropic's knowledge-work-plugins repository.